**I expect to tweak my MCP Registry listing a few times while the npm package stays at 1.2.3. How should I number those publishes?**

Use semantic prerelease versions, such as `1.2.3-1`, for the server. The MCP Registry (in preview) recommends this when you anticipate publishing repeatedly without changing the underlying package or remote URL, for instance to update other metadata. The package `version` in `server.json` remains `1.2.3`:

```json
{
  "version": "1.2.3-1",
  "packages": [
    {
      "registryType": "npm",
      "identifier": "@my-username/my-server",
      "version": "1.2.3",
      "transport": {
        "type": "stdio"
      }
    }
  ]
}
```

Plan this ahead. Semantic versioning sorts `1.2.3-1` before `1.2.3`, so if server version `1.2.3` is already published, a later `1.2.3-1` will not be marked "latest".